Code review on a veterinary clinic's scheduling agent turns up what looks like a duplicate: the Python process that executes tools hands the same secret to two different constructors. The reviewer also asks where that secret comes from.

Both uses belong there. A worker for a self-hosted Claude Managed Agents environment (`config.type: "self_hosted"`, with tools running on your infrastructure) authenticates with an environment key. It has the form `sk-ant-oat01-...`, is generated in the Console on the environment's page, and is supplied as `ANTHROPIC_ENVIRONMENT_KEY`. The Python worker pattern passes it as `auth_token` to the client and as `environment_key` to the worker:

```python
import os
from anthropic import AsyncAnthropic
from anthropic.lib.environments import EnvironmentWorker


async def main() -> None:
    environment_key = os.environ["ANTHROPIC_ENVIRONMENT_KEY"]
    async with AsyncAnthropic(auth_token=environment_key) as client:
        worker = EnvironmentWorker(
            client,
            environment_id=os.environ["ANTHROPIC_ENVIRONMENT_ID"],
            environment_key=environment_key,
            workdir="/workspace",
        )
        await worker.run()
```